**Auto mode has model and provider requirements**

Auto mode (`auto`) in the Claude Agent SDK is the permission mode where a classifier model allows or blocks actions such as shell commands and network requests before they run. It sets requirements on both the model and the provider, and some models fall outside what it supports. Trying to turn it on while such a model is active fails with `Cannot set permission mode to auto: auto mode unavailable for this model`. On Claude Code v2.1.299 or later, switching an auto mode session to an unsupported model moves the session to `default` mode.